Phase 4, Implementation, is where Anthropic's create-cowork-plugin skill has Claude create all of a plugin's files, and it sets a four-step order of operations:

1. Create the plugin directory structure.
2. Create the `plugin.json` manifest.
3. Create each component, using the exact formats in `references/component-schemas.md`.
4. Create a `README.md` documenting the plugin.

The goal stated for this phase is to create the files following best practices.